**Direct HTTP or the Python SDK: sending an API key to Claude in Microsoft Foundry**

An application that authenticates to Claude in Microsoft Foundry with an API key can write its own HTTP requests or use Anthropic's Python SDK. The two approaches supply the key and the address differently.

| | Direct HTTP | Python SDK |
| --- | --- | --- |
| Key | `api-key` or `x-api-key` header | `api_key` argument of `AnthropicFoundry` |
| Address | `https://{resource}.services.ai.azure.com/anthropic/v1/*` | `resource` or `base_url` |
| Model | Deployment name in `model` | Deployment name in `model` |

Here `{resource}` is the name of the Foundry resource, the container for your Claude deployments. With the SDK, passing `resource` is enough for the client to construct `https://{resource}.services.ai.azure.com/anthropic/`. Passing `base_url` supplies the full base URL yourself. You provide one or the other, since the parameters are mutually exclusive.

This call uses the resource name and a Claude Opus 5.6 deployment that kept its default name, the model ID:

```python
import os
from anthropic import AnthropicFoundry

client = AnthropicFoundry(
    api_key=os.environ.get("ANTHROPIC_FOUNDRY_API_KEY"),
    resource="example-resource",
)

message = client.messages.create(
    model="claude-opus-5-6",
    max_tokens=1024,
    messages=[{"role": "user", "content": "Hello!"}],
)
print(message.content)
```

Replace `example-resource` with your own resource name. If the deployment has a custom name, put it in place of `claude-opus-5-6`.

The same warning covers both approaches. Whoever obtains the key can make requests to Claude through your Foundry resource, so never commit it to version control or share it publicly. The example reads it from the environment rather than embedding it in the code.